**Hi! Users send us a real mix of files: Markdown notes, slide decks, voice memos, photos. Before I write converters myself, what can a Managed Agents agent already use?**

There is a pre-installed tool for each of those categories. In a cloud sandbox for Claude Managed Agents (beta), they line up like this:

- **Documents such as the notes:** `pandoc` for document conversion
- **Office files such as the decks:** LibreOffice, in headless form, for Office document conversion
- **Voice memos and video:** `ffmpeg` for audio and video processing
- **Photos:** ImageMagick, through its `convert` and `identify` commands

None of them needs an installation step in a `cloud` environment. If you run a self-hosted sandbox instead, the agent has only what your worker provides.